**How do I restrict a file listing to one Managed Agents session with the Anthropic Java SDK? I don't see a session parameter.**

The parameter is named `scopeId`, and its value is the session ID. Build a `FileListParams` (package `com.anthropic.models.beta.files`), set the scope, add the `managed-agents-2026-04-01` beta, and pass it to `client.beta().files().list(...)`. Walk through the results with `autoPager()` on the returned page:

```java
import com.anthropic.models.beta.files.FileListParams;

var page = client.beta().files().list(FileListParams.builder()
    .scopeId(session.id())
    .addBeta("managed-agents-2026-04-01")
    .build());
for (var entry : page.autoPager()) {
    System.out.println(entry.id() + " " + entry.filename());
}
```

Two things to expect from this list: it also includes the files you mounted into the session, and output files can take a few seconds to be listed after the session goes idle.